The `update` method of `$client->beta->vaults->credentials` in the Anthropic PHP SDK rotates an OAuth credential held in a Claude Managed Agents (beta) vault, for example after a token refresh. It takes the credential's ID by position, then `vaultID` and `auth` by name. `'type' => 'mcp_oauth'` is still included in `auth`, followed by the new `access_token`, the new `expires_at` and a `refresh` array with the new `refresh_token`.

```php
$client->beta->vaults->credentials->update(
    $credential->id,
    vaultID: $vault->id,
    auth: [
        'type' => 'mcp_oauth',
        'access_token' => 'xoxp-new-...',
        'expires_at' => '2026-05-15T00:00:00Z',
        'refresh' => ['refresh_token' => 'xoxe-1-new-...'],
    ],
);
```